# Design Note: Write Tools in Claude's Microsoft 365 Connector

Write tools are the part of the Microsoft 365 connector that lets Claude take actions in a work or school account. They work only after an admin enables them for the organization.

**Scope**

- *Email:* draft, send, and organize messages, including categories, inbox rules, and automatic replies.
- *Calendar:* create, update, and delete events, and send invitations to attendees.
- *Files:* create and update files in OneDrive and SharePoint.
- *Teams:* send a chat message, post or reply in a channel, or start a new chat.

**Limits**

Per-user limits apply. Attachments aren't currently supported, which rules out sending, forwarding, or drafting emails that carry them.

**Attribution**

An email that Claude sends includes a message header identifying it as agent-initiated. Teams messages, file writes, and calendar writes currently carry no such tag.

**Admin control over Teams**

On Team and Enterprise plans, the admin can set each Teams write tool separately. The Teams write tools launched in September 2026. In an organization that added the connector before that launch, they may be blocked by default until the admin turns them on.

**Unattended use**

The Always allow setting has a consequence that admins should weigh. Once an admin sets one of the Teams tools to Always allow, Claude may use it without asking anyone first in "Automatically approve" mode and in some scheduled tasks. Examples are a cloud scheduled task set to "Automatically approve" and a Claude Code routine.